**Decision guide: can you open Claude Code usage analytics, and where?**

Claude Code usage analytics lets an organization monitor its use of Claude Code, including productivity metrics and adoption patterns across teams. Access depends on the kind of account and on your role in it.

| Account | Roles with access | Condition |
|---|---|---|
| Team plan | Owners, Primary Owners | |
| Enterprise plan | Owners, Primary Owners, Admins | Chat + Claude Code seat on usage-based plans, or Premium seat on seat-based plans |
| API Console (Claude Console) | Admin, Billing, Developer | |

**If your organization is on a Team or Enterprise plan,** log in to your Owner or Primary Owner account and click your initials or name in the lower left corner. Go to Analytics > Claude Code, which is at claude.ai/analytics/claude-code, and then select either the "Usage" tab or the "Value" tab.

**If you work in the API Console,** the route is different. Log in to your Claude Console account at platform.claude.com and open the Claude Code page at platform.claude.com/claude-code.

**If you want to compare code shipped with and without Claude Code,** you need contribution metrics, a public beta feature that connects to your organization's GitHub account to measure the effect on engineering velocity. Check three things first. Your organization must be on a Team or Enterprise plan, because Console users don't get contribution metrics. It must use GitHub Cloud. It also can't have zero data retention (ZDR) enabled for Claude Code.